# Questions and Answers: Boundaries, Privacy and Diligence in AI Fluency for Students

**Where does the course ask students to set limits on AI use?**

Claude Academy's AI Fluency for Students course includes a self-reflection exercise with an area called AI experience and goals. One of its questions asks what boundaries the student wants to set for AI use in learning.

**What else does that area ask?**

It has three more questions. Students consider what experience they already have with AI tools, what concerns them about using AI in their studies, and what they hope AI can help them achieve academically.

**What happens to the answers?**

The reflection prepares the student to create a personal learning context document. This document captures the learner's context and goals, and it is reusable, so it can guide later AI collaborations.

**Is there a warning about sharing this kind of information?**

Yes. Care is always needed when sharing information with an AI, and the same holds for any computer system. Students should protect their own privacy and also the privacy of others.

**Which part of the AI Fluency Framework concerns responsible use?**

Diligence does. It is one of the four Ds of the framework, alongside Delegation, Description and Discernment, and its role is to ensure three qualities in AI use: responsibility, transparency and accountability.